An appliance repair app lets technicians ask about service guides, which are PDFs full of wiring diagrams and exploded parts drawings. The team's pipeline converts each guide to raw text, so any answer that depends on a drawing is missing.

PDF support in the Claude API processes PDFs to analyze both the text and the visual content within a document. Sending the guide as a PDF keeps the diagrams in front of Claude along with the written steps.

The feature rolled out in stages. On November 1, 2024, Anthropic added PDF support for the new Claude Sonnet 3.5. On November 13, 2024, it was extended to all Claude Sonnet 3.5 models. On December 17, 2024, PDF support became available without a beta header, so the repair app's requests don't need to include one.